Sometimes a search result lands in a later response than the call that started it. This occurs when the model calls one of the app's own tools alongside the search. A Swift app using Claude for Foundation Models (beta, for iOS 27, macOS 27, visionOS 27 and watchOS 27) can get such results already matched to their calls, in a conversation-wide list covering each round-trip of the tools that run on Anthropic's infrastructure. That list is read from the transcript of the `LanguageModelSession` as `claudeServerToolActivities`:

```swift
let roundTrips = session.transcript.claudeServerToolActivities
```